**`content_scan.reason` on plugins (Anthropic C# SDK)**

`content_scan.reason` is a plugin field that became an enum in Anthropic C# SDK 13.21.0, released on 2026-12-14. Its values changed format in that release, from kebab-case (words joined by hyphens) to snake_case (words joined by underscores). For example, `credential-exposure` became `credential_exposure`. The change is silent: code that compares against the old strings stops matching and raises no error.